Two log entries show that Claude is reaching your API through your own OAuth 2.0 server. The authorization server should record a JWT bearer grant whose identity token has your organization's **Subject prefix**, and the API should record a request bearing the access token issued in return. To produce them, open a new thread in a Slack channel the connection covers, not a direct message, and ask for a small read:

```text
@Claude call GET /openapi.json on https://api.example.com and tell me what the API offers.
```

This is how an admin verifies an authorization server connection in Claude Tag.